A build engineer pipes an agent's output into a log viewer. When a run behaved oddly, the log held the replies and tool results but no trace of any warning raised along the way, so she could not tell what had happened mid-turn.

Her pipeline consumes stream-json output through the Claude Agent SDK for TypeScript. Before version 0.3.283, stream-json output dropped the warnings and notices raised during a turn. Version 0.3.283 changed it to include them as `system/informational` messages.

After upgrading, she should add a case for `system/informational` to her message handler and write those messages to the log. A handler written for older versions has never seen these warnings in the stream, so one that rejects unfamiliar message kinds needs updating before the upgrade goes out.